**Policy review: a custom IAM policy draft for Enterprise Frontier Safeguards**

An engineer preparing to set up Enterprise Frontier Safeguards (EFS, in beta) on Claude Platform on AWS chose a custom policy over `AnthropicFullAccess` and submitted this list of actions:

```text
AssumeConsole
CreateWorkspace
ListWorkspaces
GetWorkspace
UpdateWorkspace
RegisterAccountExternalStorage
GetAccountExternalStorage
sts:GetWebIdentityToken
```

**Comment 1: the storage actions are incomplete.** `RegisterAccountExternalStorage` connects a storage destination and `GetAccountExternalStorage` views one. Running **Test setup** takes `ActivateAccountExternalStorage`, and workspaces can use the bucket once that test passes. Also add `ListAccountExternalStorages` to list destinations, `UpdateAccountExternalStorage` to change a display name, and `DeregisterAccountExternalStorage` to delete a destination.

**Comment 2: four organization-level actions are missing.** `GetAccountPrograms` shows what Anthropic has approved for the organization. `GetAccountWorkspacePolicy` reads the policy for new workspaces and `UpdateAccountWorkspacePolicy` changes it. `UpdateComplianceSettings` changes the Compliance API setting. These and the storage actions are `aws-external-anthropic` actions, allowed on `Resource: "*"`.

**Comment 3: absence from the reference isn't a reason to skip them.** The engineer replied that some names weren't on the "IAM actions for Claude Platform on AWS" page. Allow them whether or not that page lists them.

**Comment 4: only one STS action is present.** The principal needs `sts:TagGetWebIdentityToken` as well as `sts:GetWebIdentityToken`.

**Comment 5: the key actions were left out.** `RegisterKey`, `ListKeys`, and `GetKey` belong beside `AssumeConsole` and the workspace actions. Attaching a customer-managed key takes the KMS permissions for that key on top of these.